**No thinking field the first time, an explicit "off" the second time**

A point-of-sale kiosk writes one-line wine pairings with claude-sonnet-5-6 and never sends a `thinking` field. For retries after a refusal, the developer wants thinking plainly switched off on the fallback model, but worries that a new field will spoil the match.

Fallback credit (beta) normally requires `thinking` to be the same on both requests before the token in `stop_details.fallback_credit_token` redeems. It makes room for this case. When the refused request omitted `thinking`, the retry can include:

```json
"thinking": {"type": "disabled"}
```

There is one limit. A token from a request sent with `server-side-fallback-2026-07-01` lets a retry leave out a field that the fallback model rejects, such as `output_config.effort` or `output_config.task_budget`. A retry that uses that allowance can't also add the disabled `thinking` value.